**Raw video frame rates in the Zoom Windows Meeting SDK**

The raw video capture guide in the Zoom plugin for Claude, kept under `partner-built/zoom-plugin` in the GitHub repository anthropics/knowledge-work-plugins, lists the frame rates at which raw meeting video typically reaches a Windows Meeting SDK app. Both 720p and 1080p streams come in at about 30 frames per second (fps). Streams at lower resolutions arrive at roughly 15–30 fps. These are typical figures, and the guide pairs them with advice to process frames quickly to avoid dropping them.